**Q: Two clusters share our Claude Enterprise MCP tunnel, each with its own CA. If I take one down to free a slot, how soon can it come back?**

That depends on the certificate authority (CA) that remains. If it needs no replacement, add the removed install again and you're done. If it does need replacing, wait until the replacement procedure's last step is complete, because the returning install's new CA would take the room the procedure needs under the limit of two CAs.

Choose the install whose CA has expired or expires first, and remove any hosts you added to it before removing the install itself. When you add it back, don't reuse a revoked CA.